**Q: My manager wants numbers, not vibes, on how fast our Claude agent responds. I learn best from code I can run. Where should I start?**

Start with the Claude Cookbook notebook called "latency optimization on the Claude API", found at https://platform.claude.com/cookbook/latency-optimization-latency-optimization. It is runnable, so you can execute it instead of only reading about the method. The notebook builds a latency eval for a sample agent. Latency here means the time the model takes to process a prompt and generate an output, and the eval is the evaluation that measures it. Keep in mind that the agent under test is the notebook's own sample and not your product, so its job is to show you how such an eval gets built.